`status: "failed"` on a `tool_result` is how an async tool loop on the Claude Messages API should report a quick tool's error or a slow tool that can't start. In Python:

```python
{
    "type": "tool_result",
    "tool_use_id": call.id,
    "content": "web: the test run could not start.",
    "status": "failed",
}
```

The loop answers the call this way and continues. Letting the error end the loop loses Claude's response along with any late results (final results of background calls) about to go out. Those calls stay `running`, and resending the conversation can return the `unexpected tool_use_id` error.